**Q: Can I set Claude Enterprise sessions to expire after 30 days? Or 3?**

Neither value is offered for an Enterprise organization. The dropdown for Shortened session length, the setting that caps how long users stay signed in before they must log in again, has four Enterprise choices: 1 day, 7 days, 14 days, and 28 days. The closest match to a month is 28 days. For something near three days, you would choose between 1 day and 7 days. The 3-day option belongs to Console accounts, which have their own list of 1, 3, or 7 days.